A publishing house on Claude Enterprise asks its IT developer for this morning's usage and for December 2025. The current endpoints give neither, and the developer spots four older reports that might.

Those reports are `usage_report`, `cost_report`, `user_usage_report` and `user_cost_report` under `/v1/organizations/analytics/`. They are legacy Claude Enterprise reports, and they share the limits of the beta Usage and Cost Analytics endpoints (`/v1/organizations/analytics/usage` and `/v1/organizations/analytics/cost`): the earliest date of 2026-01-01, the 456-day lookback, and a data delay of typically 4 hours and up to 24. December 2025 is out of range, and this morning's numbers arrive no sooner.

Similar names cause confusion here. The legacy reports with no date floor are the Admin API's `/v1/organizations/usage_report/messages` and `/v1/organizations/cost_report`, a different pair that Console organizations have.